`session.status_idled` is the Anthropic webhook event that fires when a Claude Managed Agents session goes idle. Its payload is deliberately thin: `{type, id}`. A handler always follows up with two calls:

```
sessions.retrieve(id)      // to get metadata
sessions.events.list(id)   // to get the output
```

The setup guide for the Linear quickstart in anthropics/claude-quickstarts calls this webhook "a doorbell, not a delivery". The signal is pushed and the data is pulled, which the guide says keeps retries cheap and means data is never stale.